# Questions about `Content-Type`, `anthropic-version` and `anthropic-beta` on the Claude API

**My cURL body is plainly JSON. Can I skip `Content-Type`?**
No. Raw HTTP requests to the Claude API require the header, with `application/json` as its value. In cURL that is `-H "Content-Type: application/json"`.

**What does `anthropic-version` select?**
It specifies the version of the API, and every raw HTTP request must include it. The value is `2026-10-21`. The model is chosen separately, in the `model` field of the JSON body, for example `"model": "claude-opus-5-6"`.

**Does a streaming request use a different version header?**
A request with `"stream": true` sends the same `anthropic-version: 2026-10-21` and the same JSON content type as a non-streaming one:

```bash
curl https://api.anthropic.com/v1/messages \
  -H "Content-Type: application/json" \
  -H "x-api-key: $ANTHROPIC_API_KEY" \
  -H "anthropic-version: 2026-10-21" \
  -d '{"model":"claude-opus-5-6","max_tokens":64000,"stream":true,"messages":[{"role":"user","content":"Write a haiku"}]}'
```

**Why is there no `anthropic-beta` header in that command?**
The command uses no beta feature. `anthropic-beta` becomes required once a request relies on one, and it carries the IDs of the beta features in use.

**What does a beta feature ID look like?**
Refusal fallbacks on `claude-fable-5-2` are one case. That feature re-runs a request declined by safety classifiers on a fallback model, and a request that sends the `fallbacks` parameter adds `-H "anthropic-beta: server-side-fallback-2026-07-01"`. The Batches API rejects `fallbacks`. The parameter is unavailable on Amazon Bedrock, Vertex AI and Microsoft Foundry, and it is not listed for Claude Platform on AWS.

**Both values contain dates. Does the beta ID replace the version?**
They belong to separate headers with separate jobs. A beta request still sends `anthropic-version: 2026-10-21` to name the API version, and adds `anthropic-beta` to name the beta features.